Repetition is the signal to watch for while working in Claude Code. Perhaps an error from before turns up again, or you catch yourself retyping last session's clarification. A reviewer might flag a detail of the codebase that Claude should already have known, or you may notice that someone joining the team would need the same background. Each case means you are explaining something over again, and that explanation belongs in CLAUDE.md, which Claude reads whenever a session starts.